**I figured older Claude models always carry a bigger built-in tool prompt. Does that hold from Claude Opus 4 through 4.6?**

It runs the other way in that range. The system prompt that the Claude API adds when you supply at least one tool has these sizes (`tool_choice` of `auto`/`none`, then `any`/`tool`):

- **497 and 589 tokens:** Claude Opus 4.6, Claude Sonnet 4.6
- **496 and 588 tokens:** Claude Opus 4.5, Claude Sonnet 4.5, Claude Haiku 4.5
- **313 and 315 tokens:** Claude Opus 4.1, Claude Opus 4, Claude Sonnet 4

Some are retired. Claude Opus 4 and Claude Sonnet 4 remain only on Claude Models on Google Cloud (Google managed), Claude Opus 4.1 there and on Bedrock, and Claude Sonnet 4.5 on Amazon Bedrock (bedrock-runtime).